Marta, a platform engineer at a logistics company, watched an idle worker process on her test server, saw that it used almost nothing, and planned to give it the smallest container available. That process is the runner in a Claude Code self-hosted environment (public beta on Team and Enterprise plans), which runs Claude Code cloud sessions inside her own network.

Her measurement captured the wrong thing. The runner's own job is to poll for work, prepare each session's checkout, run lifecycle hooks, and start and supervise session processes. The load comes from the sessions. Each one is a Claude Code process plus everything it launches: builds, test suites, package installs and MCP servers. Marta should size the container or host for the sessions it will run, not for the runner process.